Choosing the question, checking whether the AI's output makes sense, and carrying one's own values into each exchange are tasks that stay with the person who is using AI. Claude Academy groups these three responsibilities under one name in Lesson 5 of its AI Fluency for Students course, where doing them is described as being the human in the loop.